**Short name or full path for a Google Cloud KMS key?**

The full path is the value to supply. When a Google Cloud KMS key is registered as a customer-managed encryption key (CMEK) through the Claude Platform Admin API, it is named by a resource path that runs from project through location and key ring to the key. That path goes in `key_name`, beside `"type": "gcp"`, in the dictionary passed as `provider_config` to the Python SDK's `client.organization.external_keys.create`:

```python
provider_config = {
    "type": "gcp",
    "key_name": "projects/<your-project-id>/locations/<region>/keyRings/<your-keyring-name>/cryptoKeys/<your-key-name>",
}
```

Claude Models on Google Cloud (Anthropic managed) has a separate procedure.